A contractor named Diego needs every workspace on a telemetry destination's list for an inventory export. His first attempt sends `page=2`, then `page=3`, as he would with other services he has used.

The List Telemetry Destination Workspaces endpoint in the Claude API's beta organization section does not use page numbers. Its optional `page` query parameter takes an opaque cursor, a string meant to be passed back as received, copied from the `next_page` field of the previous response. Diego leaves `page` out on the first request to get the first page, then sends each cursor he receives:

```bash
curl "https://api.anthropic.com/v1/organizations/telemetry_destinations/$DESTINATION_ID/workspaces?page=$NEXT_PAGE" \
    -H 'anthropic-version: 2026-10-21' \
    -H "Authorization: Bearer $ANTHROPIC_API_KEY"
```

Here `NEXT_PAGE` holds the last `next_page` value. When `next_page` comes back null, he has reached the last page and stops.